Agronomists fly drones over wheat fields, and their app sends the photos to Claude Opus 4.6, which reports where it sees diseased patches. The app multiplies the returned positions by a hard-coded factor to draw circles on the originals, and its per-acre price assumes today's cost per photo.

Both assumptions need attention before a move to Claude Fable 5.2. For applications coming from Claude Opus 4.6 or earlier, images carry a higher resolution and token cost that has to be budgeted for, so the per-photo estimate should be redone on Claude Fable 5.2. Any code that rescales coordinates must also be updated, which here means the hard-coded factor behind the circles.

The same migration group asks for a recount of text prompts, since identical text can take more tokens on Claude Fable 5.2.